**The Claude GitHub App in Code Review for Claude Code**

The Claude GitHub App is installed to a GitHub organization during setup of Code Review for Claude Code, a Team and Enterprise feature that isn't available with zero data retention. The app requests read and write permissions for contents, issues, and pull requests. If a repository doesn't appear when you choose which ones to enable for Code Review, confirm that you gave the app access to it during installation.